`registerAppResource` and `RESOURCE_MIME_TYPE`, both imported from `@modelcontextprotocol/ext-apps/server`, are what the example in the `build-mcp-app` skill (`mcp-server-dev` plugin) uses to serve widget HTML from an MCP server. The call takes the server, the name "Picker", the URI `ui://widgets/picker.html`, an empty object and an async function that returns the contents. The variable `pickerHtml` holds the widget's HTML with the ext-apps bundle already inlined.

```typescript
import { registerAppResource, RESOURCE_MIME_TYPE } from "@modelcontextprotocol/ext-apps/server";

registerAppResource(server, "Picker", "ui://widgets/picker.html", {},
  async () => ({
    contents: [{ uri: "ui://widgets/picker.html", mimeType: RESOURCE_MIME_TYPE, text: pickerHtml }],
  }),
);
```